**Yesterday I clicked "Yes, and don't ask again" for file edits in Claude Code, and today it's asking again. I thought that choice was forever?**

How long that option lasts depends on the tool type. For file modifications, the approval holds only until the session ends and isn't saved to a settings file, so a new session asks again. For other tools it is permanent, with different scopes:

- Bash commands: permanent per repository and command.
- WebFetch: permanent per repository and domain.
- WebSearch: permanent per repository.

An approval for a Bash command in one repository therefore carries over to later sessions there, while yesterday's edit approval expired when you ended that session.